**If lead-finder can't find anyone to contact at a company, I assume that company gets dropped?**

It stays on the list. The output template for the lead-finder skill in Anthropic's Small Business plugin includes a worked example built from made-up companies, and its third prospect, Fairmount Commercial, has no known contact. The entry is kept and reads "Contact unknown — general office line only". The template calls attention to that row: "Contact unknown, kept anyway, marked honestly." Its reason is that the business owner may already know the company, so the gap is labelled as unknown and the prospect remains visible.